**Q: How many entries do I have to write in `tools` to give Claude screenshots and the rest of the browser actions? I was about to write a JSON schema for each one.**

One entry, and no schemas. On the Claude Messages API, the browser use tool (`browser_toolset_20260801`) and the computer use tool (`computer_toolset_20260801`) are client toolsets: a single `tools` entry declares a fixed group of member tools, such as `screenshot`.

```json
{ "type": "browser_toolset_20260801" }
```

Anthropic writes each member's name, description and input schema, so there is nothing for you to author there. Execution is the part you own. "Client" means that Anthropic doesn't perform the actions: whenever Claude calls a member, your application runs that call and returns the result.